The fund-screener skill is included in the Morningstar plugin for Claude, which enables financial analysis with Morningstar's proprietary data and research. It is used when screening funds or ETFs. The criteria that it screens by are Morningstar category, ratings, fees, assets, returns or risk, and they apply to funds and ETFs alike.